Two files sit in a neuroscientist's project folder, one from a 10x run and one from Smart-seq2. He wants a single object that still records where every cell came from and that keeps the original counts for model training.

The data preparation step of the sysVI (System Variational Inference) workflow, in the scvi-tools skill of Anthropic's bio-research plugin, does this. Each dataset gets a system label naming its technology. Batch labels within each system, such as different samples, are added too. The datasets are then concatenated and raw counts are copied into a layer.

```python
adata1 = sc.read_h5ad("10x_data.h5ad")
adata2 = sc.read_h5ad("smartseq_data.h5ad")

adata1.obs["system"] = "10x"
adata2.obs["system"] = "Smart-seq2"

adata = sc.concat([adata1, adata2])

adata.layers["counts"] = adata.X.copy()
```

Later steps depend on these names: gene selection reads `system` and the `counts` layer, and model setup uses `sample` as the within-system batch.